**Declining an elicitation from a hook**

There are two points during MCP tool execution where a Claude Code hook can force a decline. To turn down the request so that no dialog is ever shown, exit with code 2 from an `Elicitation` hook. To block the response and change its action to decline, exit with code 2 from an `ElicitationResult` hook.